**Edit the policy in the Console, then delete through the API**

Deleting Anthropic's record of a customer-owned bucket sometimes requires a visit to the Claude Console first. If the bucket appears in your organization's policy, remove it there before resending the Admin API delete for its External Storage, as the record is called in Enterprise Frontier Safeguards (beta). The failed delete identifies this cause with an `error.details.error_code` of `external_storage_in_workspace_policy`.